The JFrog plugin for Claude Code has two aims, according to its marketplace listing. The first is to simplify administration of the JFrog Platform, which the plugin connects to Claude Code. The second is to bring DevSecOps context, meaning development, security and operations context, directly into the development process that agents follow. JFrog makes the plugin.